For a year-end thank-you note, an engineering manager wants to credit the colleagues who contributed skills to the company's Claude organization and those who reviewed them. His export has several rows with an author but no reviewer, and he assumes that the script is broken.

The gaps can be legitimate. In the Compliance API activity feed, `GET /v1/compliance/activities`, an `org_library_submission_resolved` activity records the outcome of a submission to the organization library. Its `submitted_by_user_id` is the member who made the submission, and `reviewed_by_user_id` is the library reviewer who made the decision. The reviewer field is unset in two cases: the submission was accepted without review (`publish_policy` "open"), or the reviewer's account had been deleted when the record was written. An empty reviewer therefore doesn't prove that no review happened. A `publish_policy` of "review" shows that a reviewer decided.